A genealogy website helps people read transcribed family letters in Italian, German and Portuguese. Today each letter is translated with one request to the Messages API on the Claude API. The next feature, a research assistant for family trees, is planned on Managed Agents, and the developer worries that it might lose the ability to handle those languages.

It won't. The Claude API offers multilingual support through two APIs, the Messages API and Managed Agents. Both carry the status Available, both cover all models, and support is always on in each. The letter translator and the research assistant can therefore both stay on the Claude API. For translation requests, the developer should name both languages in the instruction, for example: `Translate the user's message from Italian to English. Respond with only the translation.`